**Handling relayed approval text as untrusted**

Builders of a Claude Code channel server who don't control the fleet of clients connecting to it should regard the `description` and `input_preview` text in a permission request as untrusted. As for where that text goes, unmasked content is delivered solely to MCP servers the user opted in through the development flag or `--channels`. That recipient list is unaffected by credential masking, the v2.1.234-or-later behavior that swaps recognizable tokens for `[REDACTED]`. Channels are a research preview feature.